A subtitle translator tests prompts from her terminal before handing them to the engineers at a film festival. She needs two experimental Claude features active in one command. One colleague tells her to separate the names with a comma, another tells her to type the option twice.

Both colleagues are right. The Claude Platform CLI, the command-line tool, takes beta names through the `--beta` flag. A beta is an experimental feature that hasn't entered the standard API. One flag can hold a comma-separated list:

```
--beta feature1,feature2
```

The flag can also be repeated, once per name:

```
--beta feature1 --beta feature2
```

Either form enables both betas. `feature1` and `feature2` are placeholders for the exact names in each feature's documentation. The Claude API answers an invalid name, or one her organization can't access, with a `400` error.